**Q: Edited history, `prefix_mismatch_behavior` unset. Do I get a 400 or not?**

Outside five models, you may not be able to tell in advance. Except on Claude Opus 5.6, Claude Sonnet 5.6, Claude Fable 5.2, Claude Mythos 5.2 and Claude Mythos 5.1, a request with the field unset might or might not get the preserved-thinking 400. That error comes from the prefix check, which tests whether the conversation before a replayed `thinking` block is unchanged. Bedrock and Vertex add an account rule: the 400 applies to accounts and projects that first used Claude there on or after August 31, 2026, while earlier ones might or might not get it. Fix the edits, or set the field explicitly.